# Reusing a subagent definition as a teammate in Claude Code

An agent team in Claude Code is a group of sessions in which one session, the lead, spawns and coordinates the others, called teammates. The feature is experimental and off by default. Setting `CLAUDE_CODE_EXPERIMENTAL_AGENT_TEAMS=1` in `settings.json` or the environment enables it. A teammate runs in one of two display modes: in-process, where you open it from the agent panel, or split-pane, where it has a pane of its own.

Roles for teammates come from subagent definitions. In both display modes, a spawn request can refer to a subagent type from the project, user, managed, or plugin scope. A role such as security-reviewer or test-runner is therefore written once and serves both as a delegated subagent and as a teammate. You select the definition by naming it in the request to Claude:

```text
Spawn a teammate using the security-reviewer agent type to audit the auth module.
```

Claude Code then reads that definition and applies parts of it. The `model` field takes effect in either display mode, provided the spawn prompt doesn't name a model itself.

The definition's body is treated differently by mode. An in-process teammate keeps Claude Code's default system prompt and receives the body appended to it as additional instructions. For a split-pane teammate, the body replaces the default system prompt.

One field is never applied. Whether the teammate is in-process or split-pane, Claude Code doesn't use the definition's `skills`. The teammate gets its skills from your project and user settings, so a skill that the security reviewer needs has to be available there.